Engineering leaders who own their code's security make up one group that Anthropic says should attend its second-level security workshop. The other group spans security roles at many levels (engineers, analysts, architects, managers, directors and VPs) working in DevSecOps, cloud and infrastructure security, security operations, security engineering, or application and product security. The workshop in question is "Claude for Security Leaders, Level 2."